Makers of bulldozers, mining trucks, excavators and similar heavy machinery, known as OEM partners, are being offered site intelligence that lives inside the platforms they already run, so no tool switching is needed and the experience feels native. MCP is the means of embedding it. According to Anthropic's case study, the company making this offer is Presien.